### Running a policy executable with a timeout and a refresh

Suppose Claude Code should run `/usr/local/bin/claude-policy` to compute its managed settings, allow it five seconds, and repeat the run every five minutes. Both durations are written in milliseconds, as `5000` and `300000`, next to the executable's location in managed-settings.json:

```json
{"policyHelper": {"path": "/usr/local/bin/claude-policy", "timeoutMs": 5000, "refreshIntervalMs": 300000}}
```

No such program runs until an administrator adds this object, and deleting the key wherever it was set stops it again. The object carrying `path`, `timeoutMs`, and `refreshIntervalMs` is `policyHelper`.